A summer intern receives a template full of orange boxes saying things like what a table should contain, and asks whether the finished slides should keep that look.

The pitch-deck skill in Anthropic's financial-services GitHub repository (Pitch Agent plugin) answers with one principle: "The placeholder tells you WHAT to create, not HOW to format it." It then compares the placeholder input with the production output for four elements.

Instruction boxes, which have a colored background and guidance text, are removed or reformatted. Data areas reading "[Insert data here]" become actual data with clean formatting. A description of what a table should contain becomes an actual table object with rows and columns. Body text set as light text on a colored background becomes dark text on a light background. The intern's orange boxes say what content to build, and the built content gets its own formatting.